**Q: A launcher on our servers starts the SSH Code sessions for Claude Desktop. I assumed the app forwards the Google token anyway. Does it, on Claude Models on Google Cloud (Anthropic managed)?**

No. When a launcher on the host starts the session, Claude Desktop passes no credential. Put a Google credentials file on the host and have the launcher set the `GOOGLE_APPLICATION_CREDENTIALS` environment variable to that file's path. Use an identity whose only role is `roles/claude.user`. A service account key is a long-lived secret, so make the file readable only by the SSH user, on hosts you trust.

On Claude Desktop versions before 20.12914.0, SSH sessions with this provider work only with a launcher on the host or with a helper script on the user's device.